**What middleware is in the Anthropic SDK**

The Anthropic SDK, the client library for calling the Claude API, has a hook called middleware, also known as an interceptor. A middleware is code you supply that runs at two moments: before the HTTP client sends a request, and after the HTTP client receives the response. On the way out, it can inspect the request or replace it. On the way back, it can do the same with the response.

The hook exists for cross-cutting concerns, meaning behavior that applies across many API calls. Typical uses are logging, custom retries, request annotation, and sending a declined request to a fallback model.

Several middleware form a chain. Consider two of them, A and B. Your code makes an API call to the SDK, and the SDK hands the request to A. A forwards it to B, and B forwards it to the HTTP client. The response travels the same path in reverse: from the HTTP client to B, from B to A, and from A to the SDK. Your code receives the result from the SDK after the last attempt to send the request.

SDK middleware is stable on each of these platforms:

- Claude API
- Amazon Bedrock, including bedrock-runtime
- Claude Platform on AWS
- Claude Models on Google Cloud, both Anthropic managed and Google managed
- Microsoft Foundry